No reader adds anything to a stored production-day row after the fact in the claude-for-manufacturing plugin's morning plant pulse. Every field is filled in at the moment of emission, by the run that produced the day's report and from that freshly computed report. The dashboard and later pulse runs only read what was written. The pulse day record contract states the rule this way: "The producer writes every field at emit time."